Inline tool definitions, enabled by the beta `inline-tools-2026-09-15`, let a developer define a tool inside a message. Documented support covers four platforms: the Claude API, Claude Platform on AWS, Claude Models on Google Cloud (Anthropic managed) and Microsoft Foundry. Google Cloud Vertex AI and Claude in Amazon Bedrock (`bedrock-mantle`) are absent from that list. For preserved thinking, the beta matters because it provides an append-only form for a history shape that has none without it.